**`CLAUDE_CODE_AUTO_MODE_MODEL` set to a model the provider can't serve**

`CLAUDE_CODE_AUTO_MODE_MODEL` (Claude Code v2.1.302 or later) has to name a model that your provider serves. If the provider can't serve it, nothing checks your actions in auto mode, the permission mode where a classifier reviews actions instead of you. The checks fail, so Claude Code denies each action it checks. Set a model that the provider serves, or remove the variable.